A quality manager reading a nonconformance report looks at the cited requirement before any other part of it. For that reason, strictness about the citation is worthwhile, especially since recording a nonconformance without one is described as the most common way these records are written badly. Both claims belong to Anthropic's Claude for Manufacturing plugin, where they appear in the requirement-citation reference (`requirement-citation.md`) of the ncr-writeup skill.